Sometimes a summary of the earlier conversation, which server-side compaction provides, is not what you need, and the goal is to deal with one particular kind of content. Thinking blocks left from previous turns can be managed with thinking block clearing. Old tool results in an agentic workflow can be removed with tool result clearing. On the Claude API, these two strategies belong to the feature called context editing, meant for more specialized context management.